# Comparison: sessions before and after memory stores

Anthropic's Ship Your First Managed Agent workshop gives its agent team the same fictional incident, three open on-call pages, both before and after Part 3 adds memory on Claude Managed Agents. The team consists of an incident commander, which opens a thread for each page, and investigators, whose reported root causes the commander compares.

| | After Part 2 (no memory) | After Part 3 (memory stores) |
|---|---|---|
| What sessions share | Nothing | Two mounted memory stores |
| Where a repeat session begins | From zero | From the commander's own notes |
| Work on the same three pages | All of it is done again | Sometimes an answer straight from the notes in under a minute; sometimes investigators are sent back out to re-check them |

## The two stores compared

The prompt "give it memory" has Claude Code create two stores and mount both into the session.

| | Team history | The agent's notebook |
|---|---|---|
| Access | Read-only | Read-write |
| Initial contents | Seeded from `memory-seed/` | Empty |

The team, in the workshop's framing, already knows things such as which services share a database, which log lines are noise and what happened last time.

## Conditions to keep in mind

Memory attaches when a session is created, so the participant has to start a new session before the stores take effect. The notebook is still empty at that point. After the incident has been run once, the dashboard's Memory page lists the notes the agent wrote, along with a version history showing which session wrote them. The faster start appears in the session after that one, and the under-a-minute answer happens only some of the time.